**Is the advisor tool's own `model` checked too when a request uses async tools, or only the request's main model?**

It's checked. When a Claude Messages API request uses async tools (it has the wait tool, a running result, or a late result), the advisor tool's `model` has to support them. Otherwise the request returns the 400 error `cannot be used as an advisor in a request that uses async tools`.

There are two ways out: set the advisor tool's `model` to an advisor model that supports async tools, or remove the advisor tool from `tools`. Be careful mid-conversation. If `messages` have thinking blocks, either change can fail the prefix check. Removing the tool also has conditions of its own, so read the advisor tool's guidance on multi-turn conversations before you edit.